`lapsed` is an `action` value on `org_security_control_attestation_updated` activities in the Compliance API Activity Feed. It means a Security posture attestation ended automatically because the control's check result or current value differs from the one the attestation was saved on. It does not mean that an end date (`review_date`) passed. The activity can come late; treat it as a prompt to review the control it names. A generic detection query:

```sql
type == "org_security_control_attestation_updated"
AND action == "lapsed"
```